List prices, before any discounts, determine how spend is counted on Claude Models on Google Cloud (Anthropic managed). An organization with a discount should therefore choose its spend limits in list-price terms, not by the amount it expects to pay. When counted spend arrives at a limit configured in the Claude Console, API requests come back with the spend limit error.